The `package_skill.py` script, used by the skill-creator skill in Anthropic's anthropics/financial-services GitHub repository, creates a package only if the skill first passes the script's automatic validation.

```bash
scripts/package_skill.py <path/to/skill-folder>
```

On a pass, it writes a .skill file named after the skill, for example `my-skill.skill`. That file includes all of the skill's files and maintains the proper directory structure for distribution. A skill is a folder-based package, built around a SKILL.md file, that extends Claude's capabilities.